While scrolling a Claude Code transcript, a game developer named Inés sees an error right after Claude saved a new note, and she worries the note was lost:

```text
Error: this write left the memory index at MEMORY.md at 214 lines, over its 200-line read limit.
```

The note was saved. `MEMORY.md` is the index file of Claude Code's auto memory, and a write that leaves it over a read limit (200 lines or 25KB) still succeeds. The problem is on the reading side: the rest of the message warns that everything past the limit is silently dropped each time the index loads, so entries at the end are already invisible to readers. In this example the message tells Claude to rewrite the file to under 140 lines, and Inés can let Claude carry out that rewrite.